The coefficients 298, 409, 100, 208 and 516 drive the integer YUV-to-RGB math applied to Zoom Video SDK raw frames in the partner-built Zoom plugin of anthropics/knowledge-work-plugins. With C = Y − 16, D = U − 128 and E = V − 128, red is (298C + 409E + 128) >> 8, green is (298C − 100D − 208E + 128) >> 8, and blue is (298C + 516D + 128) >> 8. Any channel below 0 becomes 0 and any above 255 becomes 255. The example's code labels this the ITU-R BT.601 conversion.